**Q: Claude Code Migration Kit: when does `settings.json` go in, and who installs it?**

You install it yourself, before prompt 03. Copy `templates/settings.json` to the target repo's `.claude/settings.json`; `templates/settings.README.md` has the details. The file holds the kit's denies, the configured bans on expensive operations, and Step 2's pilot run needs them live.

It stays active through Step 4 (prompt 05), and the test denies are re-activated for the fix loops in Step 6. Prompts 03 and 04 verify that the file exists and stop if it is missing. The README notes that in one early test run this setup step was silently skipped and nothing caught it.